**After an MCP server's URL changes, the token stops being sent**

Moving an agent's MCP (Model Context Protocol) server declaration to a new path, a new subdomain or a non-default port can leave the connection without credentials in Claude Managed Agents. The platform still tries to connect, but it does so unauthenticated when nothing in the session's vault matches the new address. The field to check is the vault credential's `mcp_server_url`, since each credential is tied to one server URL and any of those three differences breaks the match.